`allowedWorkspaceFolders` in Claude Desktop on 3P can lose its effect in a WSL Code session. Three kinds of settings replace Desktop's session settings there: Claude Code's server-managed settings, managed settings in the distro, and a Windows policy with `wslInheritsWindowsSettings`. The session can then run with no sandbox, whether or not bubblewrap and socat are installed, and shell commands can read the Windows drives and write outside the listed folders, with no prompt in Auto or bypass mode. If the settings in force set `parentSettingsBehavior` to `merge`, Desktop's settings stay, but the settings in force can still undo them.